**Requesting an outcome instead of building an integration**

Building and maintaining a direct integration with something like an email provider is work that every app would otherwise repeat. An alternative is to state the desired result, for instance "schedule this meeting", and let the chat application carry it out with tools the user connected earlier. The user's consent is a condition for invoking those tools. In the Model Context Protocol (MCP), that chat application is the host, and this delegation is available to MCP Apps, the interactive HTML interfaces that servers return into a conversation.